Starting a review, or saying "go ahead" before any save has been raised and without mentioning saving, gives no permission to write a saved portfolio into the advisor's analytics platform. The same holds for asking for stress or risk numbers before learning that they depend on a save, and for a standing instruction kept in the advisor's settings. In each of these cases Claude is instructed to put the save request to the advisor. The rule is set out in portfolio-rebalance-review, one of the skills in Claude for Financial Advisors by Anthropic.